Variance is the root-cause bucket that applies, in eval hill-climbing for a Claude-powered app, when pass/fail flips between identical-code runs are as large as the round-over-round delta. It means the current lever, the thing being changed each round, is at the noise floor. The response is to report the best result so far and then choose whether to raise the number of reps (repeated runs of the cases) or change the target.